When the Claude API's beta organization analytics cost endpoint (`/v1/organizations/analytics/cost`) breaks USD cost out by dimension for a date range, the cost of an individual row has its own object type. That type is `BetaAnalyticsCostMetrics`. It is separate from `BetaAnalyticsCostGroup`, the object holding the dimension values that the row is broken out by.